A retry of `DELETE /v1/user_profiles/{id}` is the correct response when the Claude API answers the first attempt with a server error. A server error doesn't show whether the end customer's user profile was deleted, but a `404` on the retry does: it means that the first delete went through. The reason is that the user profile endpoints return `404` for an ID once its profile has been deleted.